**Toffu: a marketing plugin for Claude**

Toffu is a plugin listed on the Claude marketplace. Its listing introduces it as "Your AI marketing teammate" and says that it pulls analytics and runs ad campaigns across Google, Meta, LinkedIn and more. The plugin connects Claude to a company's marketing stack, which covers four things: ad accounts, analytics, content channels and marketing memory. The ad accounts include Google Ads, Meta Ads, LinkedIn Ads and others.

One group of Toffu's tools only reads. These read-only tools are:

- `get_account_context`
- `query_campaign_performance`
- `list_entities`
- `list_campaigns`, `list_ad_sets` and `list_ads`
- `api_request`
- `creative_report`
- `account_health`
- `get_task_result`

Among them, `api_request` carries an explicit restriction. It performs reads only, and writes sent through it are refused.

Work such as analysis, reports and drafts can be handed to the Toffu agent through the `send_message` tool. That tool has four stated limits: it cannot change ad accounts, it cannot publish content, it cannot send messages, and it cannot edit Toffu settings. When a task handed over this way leads to a proposed change, the change comes back as a draft. The user then applies the draft with Toffu's proposal tools, whose names begin with `propose_`, and with `apply_change`.